The Anthropic account team is the first contact for a platform that serves its customers (end customers) through a cloud platform and wants them to apply to Anthropic for zero data retention (ZDR). The team might need to set up access first, so the platform gets in touch before it accepts the Platform Zero Data Retention terms. Using a cloud platform doesn't change where user profiles and enrollment links are created: that remains an organization on the Claude API.